**Engineering diary: retiring an old Opus job in favor of Claude Opus 5.6**

**Monday.** The nightly report job calls an Opus model older than Claude Opus 4.1 through Claude Models on Google Cloud (Google managed). No path exists under that model's own name. Messages API code on any Opus model before Claude Opus 4.1 follows the Claude Opus 4.1 changes and checklist, so I am using those. A Claude Managed Agents workload would have needed separate steps, but this job has none.

**Tuesday.** I wanted an inventory without a diff, so I gave Claude this prompt:

```text
/claude-api list what breaks moving to claude-opus-5-6. Don't edit code.
```

**Wednesday.** Three request habits have to go. Claude Opus 5.6 rejects thinking budgets, because thinking is always on. It rejects sampling parameters, so `temperature`, `top_p` and `top_k` come out. It also rejects prefill, meaning a `messages` list that ends with a partly written assistant turn. Budgets and sampling parameters appear on the Claude Opus 4.6, 4.5 and 4.1 paths, and prefill appears on the 4.5 and 4.1 paths.

**Thursday.** The model ID is `claude-opus-5-6`, the same string as in the Anthropic managed offering on Google Cloud. Our endpoint is regional, and Google managed regional endpoints don't serve Claude Opus 5.6. I switched to a multi-region endpoint; a global one also works.

**Friday.** Finance asked for the saving. Claude Opus 5.6 costs less per token than Claude Opus 4.1, 4.5 or 4.6, yet the same text can take more tokens, so old token counts times the new rate is unreliable. With the plan agreed, I ran the prompt that edits code:

```text
/claude-api migrate this project to claude-opus-5-6
```